**To keep our stored history tidy, we strip everything except `text` and `tool_use` blocks before replaying it to Claude. That's harmless, right?**

It isn't when thinking is on. During tool use, the Claude API requires you to pass back the `thinking` blocks from the last assistant message, and your filter removes them. Skip the filtering: take the response's whole `content` array, send it unchanged as the assistant message, and follow it with the user message that carries the tool result.

```python
{"role": "assistant", "content": response.content},
{"role": "user", "content": tool_results},
```

The rule covers blocks that look empty, too. On Claude 4.7 and later models, such as Claude Opus 5.6, `display` defaults to `"omitted"`, so a block's `thinking` field holds no text. Return that block anyway.